**Corrections, formats, context and steps as skill material**

Each time a person tells an agent "check for edge case Z" or "use library X instead of Y" during real work, that correction is worth recording. So is the shape of the data at the start and at the end, any project fact, convention or constraint that had to be explained because the agent lacked it, and the order of actions that finally succeeded. These four items are what an author reviews when extracting an Agent Skill from a hands-on task.